`sts:GetWebIdentityToken` and `sts:TagGetWebIdentityToken` are two AWS STS actions that your IAM principal needs when setting up Enterprise Frontier Safeguards (EFS, in beta) on Claude Platform on AWS. The `AnthropicFullAccess` policy includes both of them. If you use a policy of your own, grant both actions in addition to the required `aws-external-anthropic` actions.